**Cost and scope of human evaluation in Claude legal summarization**

Human evaluation puts generated summaries in front of legal experts, who judge their quality. The same experts may also create the reference summaries used for comparison elsewhere in the evaluation. The drawback is scale: across many summaries, expert review is expensive and time-consuming. For that reason it is often limited to a few summaries and serves as a validation check before a Claude API legal summarization solution is deployed to production. It is one candidate method among ROUGE, BLEU, contextual embedding similarity and LLM-based grading.